**From first tool call to final report on 100,000 tokens**

A single user prompt can take several API calls to answer. In Anthropic's audit example it takes three. Call one stops at `stop_reason: "tool_use"` so the client can execute a command, calls two and three each resend the conversation plus a new `tool_result`, and call three closes with a report and `stop_reason: "end_turn"`. All three draw on the same 100,000 tokens, because messages containing tool results continue the current turn. That span is the agentic turn, the unit covered by `task_budget` on the Claude API (beta, `task-budgets-2026-03-13`).